**An unfamiliar line in a script's error log**

Noor runs a nightly job that calls Claude Code in print mode, using a model ID that her platform team defined. One morning the job's error log holds a new line on every run, and her alert that fires on any stderr output wakes the on-call engineer:

```
[claude-code:unrecognized_model]
```

This is a diagnostic from Claude Code 2.1.233 (August 14, 2026). That release made print mode write a `[claude-code:unrecognized_model]` line to stderr when a request goes out for a model ID that Claude Code doesn't recognize.

Noor first checks that the ID isn't a typo. Since it is the intended one, she doesn't need to filter the log: mapping the ID with `modelOverrides` silences the line.